**How to reinstall the sandbox chart for self-hosted Claude Managed Agents on GKE**

Use this procedure when Google Kubernetes Engine (GKE) removed the Agent Sandbox `v1alpha1` API before you switched an environment to `v1beta1`. Start only after the cluster stops listing `v1alpha1`. The reinstall wipes Helm's history for the release, while sandboxes, volumes, and network policies survive. Sessions can't get a sandbox until you finish, so rehearse on a staging cluster if you can.

**1. Edit the values file.** In the environment's sandbox values file (`cma-values.yaml`), remove `gke.sandboxAPIVersion` if you set it. Confirm that any `image.tag` or `image.references` matches your server's release. Leave every other `egress` and `gke` value alone, because the reinstall doesn't remove old policies.

**2. Reinstall.** Run these commands from the top directory of your server's release archive. They delete the objects that Helm can't update and Helm's history, and then install the chart again:

```bash
kubectl -n cma delete sandboxtemplates,sandboxwarmpools --all
kubectl -n cma delete secret -l owner=helm,name=cma
helm install cma kubernetes/chart --namespace cma -f cma-values.yaml --wait
kubectl -n cma rollout restart deployment
```

Substitute the environment's own namespace, values files, `--set` options, and Helm release name. The release name also appears in the label `name=cma`. If you use Helm 4 and the first install came from the archive's Kustomize overlay, add `--server-side=false` to `helm install`.

**3. Handle a failure.** Avoid `helm uninstall`, which would delete the sandboxes' network policies. Correct the cause and run the four commands again. When the only conflict is on `.spec.replicas`, add `--force-conflicts` to `helm install`.

**4. Update the owner references** in the environment's namespace:

```bash
for object in $(kubectl -n cma get pvc,secrets,pods,services -o jsonpath='{range .items[?(@.metadata.ownerReferences[0].apiVersion=="agents.x-k8s.io/v1alpha1")]}{.kind}/{.metadata.name} {end}'); do
  kubectl -n cma patch "$object" --type=json -p '[{"op":"replace","path":"/metadata/ownerReferences/0/apiVersion","value":"agents.x-k8s.io/v1beta1"}]'
done
```